Part 1 of the cold-start interview, the professor's setup skill in Anthropic's legal-clinic plugin, asks which practice area the clinic handles. The options offered are immigration, housing, family law, consumer protection, criminal defense, civil rights or other. A professor can name several, since many clinics handle overlapping issues. The answer feeds `/client-intake` and `/draft`, because every practice area has its own intake template and its own document templates. The skill describes practice area as the key that switches between an immigration-clinic workflow and a housing-clinic workflow.